**Our log collector reads the level from a field. Can the Claude apps gateway emit structured logs?**

Yes, as of Claude Code 2.1.319 (November 6, 2026). That release added this option to the Claude apps gateway:

```
CLAUDE_GATEWAY_LOG_FORMAT=json
```

With it set, the gateway's operational log lines become JSON with three fields: `severity`, `time` and `message`. The option was added for log collectors like yours that take the log level from a field, so point your collector at `severity` for the level. The timestamp is in `time` and the text of the log line is in `message`.